**Q: How do I make my Claude Code plugin run a formatter script each time Claude writes or changes a file?**

Use a `PostToolUse` hook whose matcher covers the `Write` and `Edit` tools. A hook is an action that Claude Code runs automatically on an event. Put this in `hooks/hooks.json` at the plugin root:

```json
{
  "hooks": {
    "PostToolUse": [
      {
        "matcher": "Write|Edit",
        "hooks": [
          {
            "type": "command",
            "command": "\"${CLAUDE_PLUGIN_ROOT}/scripts/format.sh\""
          }
        ]
      }
    ]
  }
}
```

Two more steps are required. Save the script inside the plugin at `scripts/format.sh`, and make it executable. Then load the plugin and ask Claude to edit a file to try it out.